# Monitoring plan for preserved thinking, from build to production

An agent on `claude-fable-5-2` depends on earlier reasoning reaching Claude intact. The Claude API's prefix check invalidates a thinking block when content ahead of it has changed. This plan lists what to observe at each stage.

## Before release

Run real sessions in the build with `thinking.block_binding.prefix_mismatch_behavior` at `"error"` and the beta header `thinking-binding-controls-2026-08-01` on each request. Any change your code makes in those sessions becomes a 400 that fails the build. Ordinary turns skip the code that makes changes, so pick sessions with compaction, late tool additions, changed instructions, model switches or resumption.

## In production: errors

Record every 400 that says "The block is bound to a different conversation", and handle it in code so the conversation continues. If you choose to leave `prefix_mismatch_behavior` unset, monitor traffic for failing thinking that got through to Claude.

When investigating a logged error, look earlier than the first block the API names, because the change is there. The message may also identify it: `system`, `tools`, missing or new content, the first message or block that differs, or an earlier thinking block that is missing or out of order. A person can use that sentence, but alerts and parsers shouldn't match it, as the phrasing may change.

## In production: losses without errors

| Cause of lost reasoning | Signal |
|---|---|
| `"drop_block"` | An entry, given the beta header |
| A batch item | An entry, given the beta header |
| A model switch | An entry, given the beta header |
| A move to another account | An entry, given the beta header |
| Code that sends no thinking back | No entry |

The last row needs its own check: inspect request bodies and verify that they hold `thinking` blocks.